Homeowners using a garden-design service get a planting plan that has passed an automated review. Some then ask why a shrub was chosen, and others want an irrigation layout. The service currently throws the agent's session away and pastes the old plan into a fresh one.

That step is unnecessary in Claude Managed Agents (beta, header `managed-agents-2026-04-01`). The plan was produced as an outcome, meaning a target that the agent iterates toward while a grader checks the work against a rubric. After the final evaluation, the same session has two uses. It can carry on as a conversational session, which suits the shrub question, sent as a `user.message` event. It can also take a new outcome, so the irrigation layout arrives as another `user.define_outcome` event with its own rubric. The session keeps the history of the planting-plan outcome.